**Shopify and Sidekick: an introduction**

Shopify is a commerce platform used by millions of businesses worldwide. Its customers, called merchants, range from first-time entrepreneurs to enterprise brands, and they use the platform to start, run and grow a business through online stores, brick-and-mortar locations and everything in between.

A customer base this varied arrives with varied needs. Some merchants want guidance on basic setup, while others want to run sophisticated analytics. The second kind of work typically required deep knowledge of ShopifyQL, Shopify's query language. Andrew McNamara, Vice-President & Head of Machine Learning at Shopify, put it this way: "A lot of merchants would have to really learn how to use ShopifyQL and get pretty deep into it to get insights they needed." Anthropic's customer case study on Shopify describes that learning requirement as a significant barrier between merchants and data-driven decisions, and it presents Sidekick as the answer.

Sidekick is an AI-enabled commerce assistant that Shopify built with Anthropic's Claude on Google Cloud, according to the case study. It draws on Shopify knowledge, context and data to give merchants of all sizes personalized support across a wide range of tasks. Merchants reach it through conversation, and it applies advanced reasoning to provide expert-level commercial guidance.

When the case study was written, the model behind this reasoning was Claude Sonnet 4.5. Sidekick used it to orchestrate complex reasoning chains that would typically require technical expertise.